A team that wants Opus for one Slack thread and Sonnet for another can do that, provided its organization allows both model families. Those two families are among the options on offer, and the specific models are drawn from the organization's allowed set rather than from everything Anthropic provides. This selection is part of Claude Tag, Anthropic's Slack integration for Team and Enterprise plans, which is not offered on Free, Pro, Max, or Ultra plans or for third-party deployments.